**Reading the round-0 diagnostic: the top-row pattern**

One outcome of the round-0 diagnostic, the profiling step that precedes a Claude model × effort cost search, is a workload that is output-heavy, multi-turn and effort-sensitive. That combination predicts where the winner lies. The cheapest configuration that still clears the quality floor is expected near the low-effort cells of the top rows, meaning the most capable tiers in the grid. Repeat runs should be budgeted for those cells. The prediction is an expectation, and the search still verifies it on the app's own eval.